**I'm new to running our Claude organization. Should I just switch on every connector and let people sort it out?**

No. Anthropic's rollout advice for nonprofits is to decide which connectors you want on day one and add only those. Connectors link Claude to other systems, such as Google Drive, Gmail or Salesforce, and an Owner manages them under Organization settings > Connectors. Adding one doesn't have to be all or nothing: on both the Team and Enterprise plans you can restrict what each connector is allowed to do, and that restriction applies across the whole organization. Name the connectors that are on in your AI use policy so staff know to use them, and tell them whom to ask before connecting anything else.